**Our C# worker marks a Claude Managed Agents job as successful whenever the event stream closes without an exception. Any problem with that?**

Yes: the stream can end while the turn is still unfinished. With the beta Managed Agents API (`client.Beta`), the run is over only after a `BetaManagedAgentsSessionStatusTerminatedEvent`, or a `BetaManagedAgentsSessionStatusIdleEvent` whose stop reason isn't `requires_action`. Set a `done` flag when one of those arrives and check it after the loop:

```csharp
if (!done) throw new IOException("The stream ended before the turn did; reconnect.");
```

When the flag is false, reconnect by opening a new stream with `client.Beta.Sessions.Events.WithRawResponse.StreamStreaming(session.ID)`, then read the session's status and event history, since the new stream delivers only later events. Don't send the user message again, and never start a tool call twice.